A firmware developer wrote an async tool that flashes a test board through a blocking vendor library, then awaits a step that releases the board. It runs under the Anthropic Python SDK's self-hosted environment runner, the beta feature that executes a managed agent's tools locally. After one long run, the board stayed locked.

Two rules for writing tools apply to her code. First, async tools must stay non-blocking. She can run the vendor call with `anyio.to_thread.run_sync`, or rewrite the tool as a sync function decorated with `@beta_tool`. A sync tool that needs async code calls it with `anyio.from_thread.run`.

Second, a call can be cancelled, either by an interrupt or by the 325 s limit. Whatever an async tool awaits in order to clean up should therefore be shielded from cancellation. In her case, that is the awaited step that releases the board.